By default, the Chat SDK × Claude Managed Agents quickstart in anthropics/claude-quickstarts binds to `127.0.0.1` and listens on port `3000`, serving its chat UI from that same port. The port changes through `PORT`. Binding to `0.0.0.0` is done through `HOST`, but only once the demo `getUser` (the auth function in `src/bot.ts`) has been replaced. For a different model, `npm run setup` and `npm run update-agent` both apply an override, which is read from the optional variable `QUICKSTART_MODEL`.